**Questions and answers about Claude's voice mode on a phone**

*What is voice mode for?*
It lets you hold a whole conversation with Claude by speaking and listening instead of typing and reading, which helps when your hands are busy. People use it for daily planning briefings, for learning while commuting, exercising or doing chores, for developing ideas out loud, and for practicing interviews or important conversations.

*How do I begin on iOS or Android?*
Open the Claude app and tap the voice mode icon in the text input field. It is the sound wave symbol beside the microphone icon. Choose a voice and start speaking.

*Can I speak my own language?*
These languages work on all plans, on Claude Mobile, Claude Desktop and the web. All but English are in beta.

- Europe: Belarusian, Bosnian, Bulgarian, Catalan, Croatian, Czech, Danish, Dutch, English, Estonian, Finnish, French, German, Greek, Hungarian, Italian, Latvian, Macedonian, Norwegian, Polish, Portuguese, Romanian, Russian, Serbian, Slovak, Slovenian, Spanish, Swedish, Ukrainian
- Middle East and Africa: Amharic, Arabic, Egyptian Arabic, Hebrew, Persian, Swahili, Turkish
- South Asia: Hindi, Kannada, Marathi, Tamil, Telugu, Urdu
- East and Southeast Asia: Cantonese, Chinese (Mandarin), Indonesian, Japanese, Korean, Malay, Tagalog, Thai

*Can Claude build a spreadsheet while we talk?*
Yes, on Pro, Max, Ultra and Team plans, though not on Free or Enterprise or in Claude for Apple Watch. Start voice mode in a chat, say what you need, and keep talking while Claude works. Claude reports results during the conversation, and the finished work opens in the same chat. Such tasks count toward your usage limits, so you may hit them sooner than in a regular voice conversation.